Logistic regression is the method for a binary primary endpoint in Anthropic's clinical-trial-protocol skill, found in the anthropics/life-sciences repository. The model is written as:

`logit(P[success]) = Intercept + Treatment + [Covariates]`

The protocol reports the odds ratio (OR) with a 95% confidence interval, a Wald or likelihood ratio p-value, the risk difference and the relative risk. As an alternative, the skill lists a chi-square test, or Fisher's exact test if counts are below 5.